**`authentication_error` (401) in the Claude API**

`authentication_error` accompanies HTTP 401 and reports an issue with the credential sent to the Claude API. An API key that is malformed, revoked or expired is a typical example. The possible causes widen on cloud platforms. On Claude Platform on AWS, the error can also indicate trouble with AWS credentials or the SigV4 signature. On Claude Models on Google Cloud (Anthropic managed), a 401 can come from a problem with Google Cloud credentials.